The hiring-review skill in Anthropic's employment-legal plugin (GitHub repository anthropics/claude-for-legal) devotes Step 4 of its workflow to jurisdiction-specific requirements. It tells Claude to look up the hire's jurisdiction in the table stored at `~/.claude/plugins/config/claude-for-legal/employment-legal/CLAUDE.md` and then research four common categories for each hire: pay transparency, ban-the-box (limits on criminal-history inquiries), salary-history limits, and required offer-letter or onboarding notices. Claude is instructed to cite primary sources and to verify that they are current.